**Q: I've built integrations before, so I assume the review-reputation skill in Anthropic's Small Business plugin retries a few times when PayPal throttles dispute queries?**

It does the opposite. The skill's gotchas file says PayPal's disputes API throttles aggressively on date windows with many disputes, and that silent retries burn the user's time with no feedback. On the first rate-limit error, Claude is told to skip PayPal, continue with the remaining connectors, and add this line to the report's Sources section:

```
PayPal: rate-limited — not included
```

Claude should also mention that the user can try again with a narrower date window.